**Q: What text is supposed to go above and below a chart made with the claude-tag-data-viz plugin, and can any of it be left off?**

The plugin's graphing skill gives three pieces of text three separate jobs. The title states what the chart shows. The subtitle carries the time range or scope. The source caption says where the data came from and when. Any of them can be dropped, but the skill says to skip one only deliberately. In a matplotlib script, all three are passed to `finish` from the skill's `chartkit` library, imported as `ck`:

```python
ck.finish(ax, title="What the chart shows", subtitle="scope or time range",
          source="source: where the data came from, date")
```

`finish` draws a left-aligned bold title, a muted subtitle and a small provenance caption.